Launch is a week away for a music app's mood search, and the team can't agree. Listeners describe a feeling, the app returns tracks from its catalog, and Claude adds a couple of sentences about each pick. Does that commentary make the output open-ended?

When it is unclear whether an offering on Claude Platform is promptable (open-ended instructions and output) or non-promptable (either or both reliably limited), contact your Anthropic account team before going live. The message should describe three things: what end customers, meaning your own customers, can enter; what they see; and how you enforce the limit. For this app, that covers the mood box, the tracks with commentary, and whatever mechanism restricts the replies. Until the account team answers, the team treats mood search as promptable.